The `error` object on `workflow_run.error` holds two fields, `type` and `message`. Claude Managed Agents (beta) uses the same pair in `result.error` on `workflow_run.status_ended` when a dynamic workflow run (agent-started work inside a multiagent session) ends in failure. The ended event's `result` then has this shape:

```
{"type": "error", "error": {"type": ..., "message": ...}}
```

Only the location differs. On `workflow_run.error` the object is the event's own `error` field, while `workflow_run.status_ended` has no top-level `error` and nests it inside `result`.